**Checking on an MCP task until it ends**

After a Model Context Protocol (MCP) server answers with a task handle, the client still has to learn how the work turns out. It does so by asking repeatedly for the task's state, passing the `taskId` each time. Replies report the current status, for example `working`, and once the status is terminal the reply includes the final result or error, so polling can stop. The MCP Tasks method for these requests is `tasks/get`.